# How to open the firewall for automatic plugin updates

These steps apply to local Code sessions in Claude Desktop on third-party (3P), where Claude Code fetches plugin updates from Git hosts.

1. **List the marketplaces that have auto-update on.** The host of each one goes on the perimeter firewall allowlist.

2. **List where their plugins come from.** A marketplace and its plugins can sit on different hosts, so add the plugin hosts too, for example `github.com`.

3. **Read the port from each address.** The form of the marketplace's or the plugin's address determines how Claude Code connects:

   | Address form | Connection |
   | - | - |
   | Starts with `https://` | HTTPS |
   | Starts with `git@` | SSH, port 22 |
   | Listed by the marketplace only as a GitHub `owner/repo` name | SSH only, port 22 to `github.com` |

4. **Prepare devices for `owner/repo` plugins.** The open port is half of the requirement. Such a plugin has no HTTPS update path, so the device also needs SSH set up for GitHub.

5. **Cover SSH hosts on newer versions.** With Claude Desktop 20.3155.0 or later, or 19.39161.0 or later when you use the Enterprise Admin Console, an SSH host needs access to the same marketplace and plugin hosts for the plugins that are installed on it.

A session that starts normally is not evidence that the rules are complete. When one of these hosts is blocked, sessions start anyway, and any plugin that Claude Code can't fetch remains at the version already installed. Checking the in-app **Egress** list isn't enough either, because it can omit these hosts.